A team lead at an engineering consultancy had, in October 2024, a set of dense technical reports needing complex analysis. Results could wait a day, so he looked for the bulk price of the Claude model pitched at difficult work.

The figures appeared in Anthropic's October 8, 2024 announcement of the Message Batches API, a way to process large volumes of queries asynchronously at lower cost. Anthropic described Claude 3 Opus as a powerful model for complex tasks, with a 200K context window. Its batch pricing was $7.50 per million input tokens and $37.50 per million output tokens. A job with 2 million input tokens and 1 million output tokens on Claude 3 Opus would have cost $15 for input and $37.50 for output, $52.50 altogether.